A home-made converter class has grown to dozens of branches in an astronomy club's event planner. It exists only to turn Java booleans, numbers, lists and maps into raw JSON values for requests to Claude.

The Anthropic Java SDK covers those cases with one call. `JsonValue.from(...)`, in `com.anthropic.core.JsonValue`, is the most straightforward way to create a JSON value. It accepts primitives, converts a list into an array, converts a map into an object, and handles nesting to arbitrary depth:

```java
import com.anthropic.core.JsonValue;
import java.util.List;
import java.util.Map;

JsonValue nothing = JsonValue.from(null);
JsonValue flag = JsonValue.from(true);
JsonValue count = JsonValue.from(42);
JsonValue text = JsonValue.from("Hello World!");

// ["Hello", "World"]
JsonValue array = JsonValue.from(List.of("Hello", "World"));

// { "a": 1, "b": 2 }
JsonValue object = JsonValue.from(Map.of("a", 1, "b", 2));

// { "a": [1, 2], "b": [3, 4] }
JsonValue nested = JsonValue.from(Map.of("a", List.of(1, 2), "b", List.of(3, 4)));
```

The planner's developer can pass the app's existing lists and maps to `from(...)` and delete the converter.